Writing content into particular CMS (content management system) components, within governance constraints and a design system's specifications, calls for detailed instruction-following. Such work often goes to Claude on one marketing platform. It arises when a marketer asks for page variants for an experiment, a content update described in a Jira ticket, or a landing page based on a Figma file, and an engine splits the request into subtasks. That orchestration engine belongs to Gradial, profiled in Anthropic's Claude Opus 4.7 case study.